**Excel vanished while Claude for M365 was working. Which Windows log entry proves it crashed?**

Look for event 1000. On Windows, open Event Viewer, select Windows Logs, then Application, and scan the entries near the time Excel closed. Filter your attention to the Office executable involved: `EXCEL.EXE` here, or `POWERPNT.EXE`, `WINWORD.EXE` or `OUTLOOK.EXE` for the other apps. An entry with ID 1000 at the Error level records the crash itself. Microsoft Learn puts it this way: "The Event ID 1000 with the Error level is the actual application crashing event." That entry also names the faulting module. If you see event 1002 instead, the app hung rather than crashed.